A stacked bar chart at a sporting goods distributor should separate Claude conversations that ran on laptops from those that ran in the cloud, but the developer's merged table has no such column.

Two fields from the Compliance API session endpoints (Claude Enterprise only) reveal the family:

| Family | ID prefix | `product_surface` |
| --- | --- | --- |
| Local | `clls_` | `cowork`, `claude_code`, `claude_science`, `claude_in_chrome`, values starting with `office_agents` |
| Remote | `cse_` | `cowork_remote`, `claude_tag`, `claude_projects` |

Group on `product_surface`, matching `office_agents` as a prefix, because local session IDs are to be treated as opaque strings whose format might change without notice. Coverage is stable for Cowork, Claude Code and Claude for Microsoft 365 and in beta for the other products. Rows that came from OpenTelemetry logging can't be sorted this way, as neither ID prefixes nor `product_surface` values apply to it.